**Why skeptics belong among a retailer's AI advocates**

Skeptics ask questions that expose legitimate implementation concerns, so a retailer should recruit them alongside enthusiastic early adopters, respected managers with influence over peers, and technical experts who know legacy systems as well as AI. All of these people, drawn from every level of the organization, should receive extra training, direct access to leadership, and recognition that makes their advocacy visible. Anthropic's Enterprise AI Transformation Guide for Retail calls them change champions.